Claude Code is described as "made for enterprise" on Anthropic's code modernization page. Anthropic says it integrates with what an organization already runs: CI/CD pipelines (continuous integration and delivery or deployment), version control systems and development workflows. The same claim states that this integration comes while ensuring enterprise-grade security and compliance.